**Which organization can a test user link to a Linked billing app?**

*We only have one Claude organization, the one that owns the app. Do testers need a second one, and what permissions do they need?*

A test user links an organization in which they have the Admin role or the Billing role. Until your Linked billing app (Claude Platform OAuth, beta) is live, the linked organization is allowed to be the one that owns the app, so your single organization can serve. A narrower rule applies if Anthropic has limited your organization to billing customers. In that case, a link to the owning organization works only while the app's status is **Testing**, before you publish.